**Looks like a bug: `drop_block_probe.py --json` cut an unrelated validation error down to almost nothing. Where did the message go?**

That behavior is deliberate. Claude API validation messages can echo values from the request, and the requests this preserved-thinking probe replays are real user conversations. To keep message content out of the JSON file, the probe reduces every error to its type and field path, except the 400s raised by the conversation check itself (the check that matches `thinking` blocks to earlier content on models such as Claude Sonnet 5.5), which it stores as a reconstruction of their fixed form. The full error text still prints on the terminal, so read it there while debugging.